The `cold-start-interview` skill in Anthropic's commercial-legal plugin (claude-for-legal repository) names the parts of the practice profile that are most often adjusted after first setup. According to its closing note, they are the escalation thresholds and approval matrix, the playbook positions on "LoL / indemnity / DPA" (LoL being limitation of liability), and the "one thing" deal-breaker. The practice profile is the editable text file in which the interview records the team's playbook and escalation rules.